**What the estimator sees at Gate 3**

Gate 3 is step 8 of the `rfq-to-quote` skill in the Claude for Manufacturing plugin. It follows step 7, which drafts an internal estimating model of a customer's part. The skill instructs Claude to stop at this gate and announce the stop: *"Paused at Gate 3, step 8. The model for line 1 is built and drafted below. Confirm or correct it; hours are derived from what you confirm."* The last clause gives the reason for the pause, since the hours rest on whatever the estimator accepts.

The display is assembled per quote line. It opens with the geometry path that ran and the model's document reference, or a statement that the features were hand-entered, or that no model was built and why. It names the drawing revision every feature was read from. It lists the tolerances as read, each with its reading basis and source, and the datums, both stated and inferred, with the inferred ones given by name. It also covers the stock and its fit check with any flag, the operation list setup by setup with its assumptions, the integrity result, and `questions_for_estimator`.

Two items are designed to make checking quick. First, every modelled feature appears with its dimension and its source, meaning the drawing view and zone it was read from or the general note applied to it. A feature list with no sources would leave the estimator re-reading the drawing to check it. Second, the read-back from the model is set against the hand calculation with both numbers visible, as in *"volume 1.6858 in³ (model) against 1.6858 in³ (hand calc from the drawing)"*. The word "matches" is never shown as the only result.